Lena, a startup engineer, has been using Claude Code after signing in through the browser, which gave her an OAuth session. Now she wants it to use an API key, so she exports the key in her shell and expects the switch to happen automatically:

```bash
echo $ANTHROPIC_API_KEY
```

The key prints correctly, yet setting the variable is only part of the job. Claude Code asks once, on first use, whether to trust the key in `ANTHROPIC_API_KEY`. The key takes precedence over any OAuth session only after that approval has been given.

Lena therefore needs to approve the key when Claude Code prompts her. An unapproved key is also one of the common reasons for seeing "Not authenticated" in Claude Code while the variable is set, so the approval is worth checking whenever that message appears.